A developer launching a recipe-suggestion app on the Claude API has two worries that feel alike. One is a surprise bill at the end of the month. The other is that a dinner-time rush might get requests turned away. Claude Platform handles these with two different kinds of limit.

Spend limits deal with money: they set the maximum monthly cost an organization can incur for API usage. Rate limits deal with volume: they set the maximum number of API requests an organization can make over a defined period of time.

For the recipe app, the monthly bill is a spend limit question, and the dinner-time rush is a rate limit question. The developer checks the two separately in the Claude Console, at `platform.claude.com/spending/spend-limits` for cost and `platform.claude.com/spending/rate-limits` for request volume.